**Can a Managed Agents session be created with no model set at all?**

No. Each session in Claude Managed Agents (beta) must have a model, which makes `model` the one override field that can never be cleared. If an `agent_with_overrides` object, the form of `agent` that changes configuration for a single session, contains `model: null`, the request fails with HTTP 400 and the error `agent_model_required`.

Two valid options remain. Leave `model` out, and the session inherits the model of the agent version it references. Or supply a replacement such as `{"id": "claude-opus-5-6"}`, which takes the place of the agent's whole `model` object for that session. With a replacement, the agent's `effort` and `inference_geo` don't carry over, so restate them inside the new object if you want them.